**Starting a fresh streaming agent on the Claude API with a handful of my own tools. Should eager input streaming be on or off to begin with?**

On. The recommended default has two conditions: the request is streamed, and it defines user-defined tools. Streamed means `client.messages.stream(...)`, `stream=True`, or the tool runner (beta) with streaming on. When both conditions hold, set `eager_input_streaming: true` on each of those tools, so their input streams as it is generated instead of being buffered and validated one parameter at a time.

Leave it off if your client has no way to handle invalid JSON, because eager streaming removes the API's validation. The rule covers your own tools only; server tools such as `web_search` don't accept the field.